Behind an online chess-training site, a Python script full of `if` statements decides whether a change goes to the saved reviewer agent or the saved test-writing agent. The developer would rather let an agent route the work.

With Claude Managed Agents (beta), a lead agent names the agents that it can delegate to, its subagents, in the `multiagent` argument of `client.beta.agents.create(...)` in the Python SDK:

```python
lead_agent = client.beta.agents.create(
    name="Engineering Lead",
    model="claude-opus-5-6",
    system="You coordinate engineering work. Delegate code review to the reviewer agent and test writing to the test agent.",
    tools=[
        {"type": "agent_toolset_20260401"},
    ],
    multiagent={
        "type": "multiagent_20261001",
        "subagents": {
            "type": "enabled",
            "predefined_agents": [
                {"type": "agent", "id": reviewer_agent.id},
                {"type": "agent", "id": test_writer_agent.id},
            ],
        },
    },
)
```

`reviewer_agent` and `test_writer_agent` are the agents created earlier. Dynamic workflows are enabled by default with this type, so the lead can also plan large work that runs many agents in the background unless workflows are turned off. It can delegate to unsaved inline agents too, until those are disabled. On Amazon Bedrock, the `multiagent_20261001` type is not available.